`headersHelper`, the helper used for MCP (Model Context Protocol) server authentication in Claude Code, was improved in version 2.1.193 (June 25, 2026). From that version, a tool call that returned 401 or 403 made the helper re-run and reconnect automatically. The same version added a notice at startup that appears when MCP servers need authentication and points the user at the `/mcp` command.